Sofia, a freelance developer, has just installed an add-on to Claude Code for her client's LLM observability platform. She is hunting for a list of commands to memorize before she starts.

The add-on is the Langfuse plugin, and it is used by asking Claude for Langfuse tasks in natural language. Langfuse is the open-source LLM engineering platform for tracing, prompt management and evaluation. Example requests for the plugin include:

- "Set up Langfuse tracing in my project"
- "Migrate my hardcoded prompts to Langfuse"
- "Query my recent traces using the Langfuse CLI"
- "Add a Langfuse experiment gate to my CI pipeline"
- "How do I capture user feedback with Langfuse?"

Four of these ask for work to be done and the last is a how-to question. Sofia can phrase her own client tasks the same way.